**Briefing: "The expanding toolkit" at Code w/ Claude 2026**

"The expanding toolkit" is one of the sessions of Code w/ Claude 2026. Its subject is a set of capabilities that now sit inside the model itself.

The session's description opens with a claim about the year leading up to it. During that year, it says, capabilities that used to require heavy scaffolding moved into the model. Scaffolding here means the supporting structure built around a model to make up for what the model does not do alone. The description names four examples and signals with "and more" that the list is not complete:

- reliable tool use
- context management
- writing and running code
- computer use

From that premise the session sets out to do three things. First, it walks through the capabilities themselves. Second, it shows what changed between model generations, so that the shift can be seen as a difference between earlier and later models. Third, it demonstrates how the capabilities compose, meaning how they work in combination, to form agents.

The description states the goal for those agents as a contrast. They are "agents that finish work instead of just starting it." The emphasis falls on completion: the combined capabilities are presented as what carries an agent through to the end of a task.